A consultant setting up a fresh laptop for a mainframe migration wonders what to install and whether the work can proceed without the client's compiler.

The Code Modernization plugin for Claude Code lists optional helpers, and its `preflight` command checks them all. `scc` or `cloc` supplies size metrics. Python 3.8 or newer, available as `python3` (on Windows `python` or `py -3` works), is used for the map, the shard builder, the proof and the report. The whole system should be in the tree, including deployment descriptors, copybooks and DDL, because entry points and data lineage need them.

A build toolchain for the stack enables the strongest proof, which runs old and new code side by side. Without one, the plugin falls back to recorded-output tests and says that it has done so.